**Decision guide: which Claude API billing document to expect, and where to get it**

Two questions settle which document Anthropic issues for Claude API and Console usage and how to obtain a copy.

**Question 1: how does the organization pay?**

| Billing arrangement | Document | When it is issued | What it covers |
|---|---|---|---|
| Paid usage contract | Usage invoice from Stripe | At the end of every calendar month | Aggregated usage across API calls, playground chats, and other services on the account |
| Prepaid billing | Credit purchase receipt | With each usage credit purchase | That purchase, including one made automatically by auto-reload |

An accountant at a contract customer should look for one aggregated usage invoice per calendar month. At a prepaid customer, the count of receipts follows the count of credit purchases, so three manual purchases and two auto-reload purchases yield five receipts.

**Question 2: who is looking, and is the document in the Console?**

- If you hold the Admin or Billing role, log in to the Console and go to the Invoice history section.
- If you want the file right away, click "Download," which saves the invoice directly.
- If you would like to see it first, click "View." The invoice opens in a new Stripe tab and can be downloaded there.
- If you have neither role, ask a user with the Admin or Billing role, since Console invoices are available to those users.
- If the receipt or invoice is older and isn't available in the Console, contact Anthropic's Support team.